**Q: ops agent on Claude Fable 5 has shell access. logs show a familiar timeout, runbook says restart. should it just restart?**

Not on resemblance alone. A signal that looks like a known failure may have a different cause, and a restart changes system state, as deletes and config edits do. Tell Claude Fable 5 to confirm first that the evidence supports that particular action:

```text
Before running a command that changes system state (restarts, deletes, config edits), check that the evidence actually supports that specific action. A signal that pattern-matches to a known failure may have a different cause.
```

In your scenario, the test is whether the evidence points to a restart as the right move for this timeout, and a match with past incidents doesn't settle that.